Standing up a second organization, working out domain verification for both, and re-provisioning every member who moves: that is the work of dividing one Claude Enterprise organization into two. Combining two into one is blocked by the same barrier from the other direction, and either change is disruptive for the members involved and amounts to a full rebuild. The reason is the organization boundary, the enclosure around members, groups, settings, and data, which nothing crosses.